**Q: A teammate told me the `fdrl_` and `svac_` values for Claude Code Action can be committed straight into the workflow YAML instead of going into GitHub secrets. Is she correct?**

She is. The Workload Identity Federation inputs of Claude Code Action are identifiers, not credentials. That covers the federation rule ID (`anthropic_federation_rule_id`), the organization ID (`anthropic_organization_id`), the service account ID (`anthropic_service_account_id`) and the workspace ID (`anthropic_workspace_id`). They can live directly in the workflow file, or in repository variables if you prefer.

Authentication itself comes from an exchange: the action fetches the workflow's GitHub Actions OIDC token and trades it for a short-lived Anthropic access token.